Finding a project that a former colleague shared before being removed from a Claude Team or Enterprise organization depends on how it was shared. People who were invited individually find it under "Shared with me". If it was shared organization-wide, it shows under the "Team" tab, and each remaining member's permissions decide whether they can view or edit it. The exception is the new version of projects (beta), where other members can't open a removed user's projects.